The IT head of a mid-sized Japanese manufacturer has a handful of developers and no experience bringing AI into their work. He would like to find a domestic company willing to pass on what it has learned.

Classmethod, a Japanese cloud integrator that used Claude Code, a command-line AI coding tool, was moving in that direction. At the time of Anthropic's customer story, it was working to extend these capabilities beyond its own engineering team, opening access to AI-powered development tools among its clients. By sharing AI-driven development know-how and deployment strategies, it was positioning itself to help other Japanese companies make the transition to AI-augmented engineering.

Its stated vision was to transform how software gets built in Japan, enabling small teams to match the productivity of much larger organizations with Claude Code.